The project detail, attachments, and collaborators endpoints of the Claude Compliance API share one 404 body, of type `not_found_error`, for a project ID that does not exist or has been deleted: `No project is found with the provided id.` Treat it as evidence, not proof, that the project is gone. The API does not return every project in the new projects experience, so a project that still exists can produce a project-not-found 404 as well.